# Configuration review: a Bedrock Mantle profile for Claude Desktop on 3P

An administrator drafted these managed settings for Claude Desktop on 3P (third-party inference), with **Inference provider** set to **Bedrock Mantle**, Amazon Bedrock's Anthropic-native API surface.

| Key | Draft value |
| - | - |
| `inferenceBedrockRegion` | `us-east-1` |
| `inferenceBedrockBearerToken` | the Amazon Bedrock API key |
| `inferenceBedrockAwsDir` | `~/.aws` |
| `inferenceBedrockAwsCliPath` | `aws` |

**`inferenceBedrockBearerToken`: correct.** This string key (since 1.2581.0, labeled **AWS bearer token**) is where the Mantle token goes. It stores a static credential, and where a provider supports profile or helper-script credentials, those are preferred. Mantle has no named-profile support, so the alternative is a helper script set in `inferenceCredentialHelper`.

**`inferenceBedrockAwsDir`: remove.** Shown as **AWS config directory** (string, since 1.2581.0), it identifies the folder that holds the AWS config and credentials files, and it defaults to `~/.aws` when no bearer token is set. Mantle ignores it.

**`inferenceBedrockAwsCliPath`: remove.** Mantle ignores this key too. The value is also the wrong shape: **AWS CLI path** (string, since 1.13576.0) takes an absolute path to the `aws` executable. An administrator who wants the executable found on PATH leaves the key unset.

**Missing key.** Mantle has no model-list endpoint, so `inferenceModels` is required.

**Rollout note.** The draft announcement tells users that server-side Web Search will be available. Delete that line. Mantle doesn't support server-side Web Search, which matches the standard Amazon Bedrock provider.